**True or false: six claims about Claude SDKs and Amazon Bedrock**

Background: on Amazon Bedrock's `bedrock-runtime` endpoint, Claude models numbered 4.6 or lower don't support API version `2026-10-21`, the default of the latest Anthropic SDK.

**"Every Anthropic SDK has an older release to stay on."** False. The Rust SDK, added with `cargo add anthropic --features bedrock` and `cargo add tokio --features macros,rt-multi-thread`, has no version from before `2026-10-21`. For models numbered 4.6 or lower, its client needs the `anthropic-version` header set to `bedrock-2023-05-31`.

**"Python and PHP share one version ceiling."** False. Python uses `pip install -U "anthropic[bedrock]<2"`, and PHP uses `composer require "anthropic-ai/sdk:<1.0" aws/aws-sdk-php`. Each command lands on that SDK's last major version before `2026-10-21`.

**"The C# Bedrock package picks up the region from the AWS configuration file."** False for the version installed by `dotnet add package Anthropic.Bedrock --version 0.14.1`. The region comes from the `AWS_REGION` environment variable, which must be set.

**"A C# project may reference `Anthropic` next to that package."** True, provided `Anthropic` remains below version 13. The model-listing example additionally takes `AWSSDK.Bedrock`.

**"One `go get` covers everything in Go."** False. `go get github.com/anthropics/anthropic-sdk-go/bedrock` brings in Bedrock support, but Anthropic's example for listing available models also requires `go get github.com/aws/aws-sdk-go-v2/service/bedrock`.

**"AWS billing is possible only through Bedrock."** False. Claude Platform on AWS, which Anthropic operates, bills through AWS Marketplace and typically gives same-day access to features. A migration guide serves existing Bedrock users.